**Why a Managed Agents tool call pauses for approval**

Two situations make a tool call wait for your decision in a Claude Managed Agents session, a beta feature. Either the tool's permission policy is `always_ask`, which holds every call, or the policy is `auto` and the server's evaluation ends without a determination. To spot such a call, look at the `agent.custom_tool_use`, `agent.mcp_tool_use`, or `agent.tool_use` event that the session emits: its `evaluated_permission` field reads `"ask"`. The `evaluation` object tells you which policy applied, so a `bash` command held by `always_ask` shows `"evaluation": {"type": "always_ask"}`.